Priya maintains a small Python web app on a Mac. Last week a cleanup command deleted files in the wrong folder, and she wants Claude's shell commands kept inside her project directory.

Bash sandboxing in Claude Code fits this need. A sandbox is a set of limits the operating system places on a running program, and the feature is off until enabled. Priya types this inside Claude Code and picks a sandbox mode:

```
/sandbox
```

By default, sandboxed commands can then write to the folder where she started Claude Code and to a temporary folder that Claude Code creates, while other writes can fail. On Linux or WSL2, she would have to install two packages first. Bash sandboxing catches mistakes, but it isn't a security boundary: someone who controls the commands Claude runs, such as through a malicious repository, can get around it.